One call to a tool stalls until the client responds, while another call to the same tool fails at once and the agent moves on. In Claude Managed Agents, both can happen under a single setting. The stalled call is one on which the server came to no determination, so it was marked `evaluated_permission === 'ask'` and needs a `user.tool_confirmation`. The failed call was refused by the server (`evaluated_permission === 'deny'`), which hands the agent an error tool result and leaves the session running. The setting behind both is `permission_policy: { type: 'auto' }`.